# Where to look: a guide to what the code-modernization plugin shows and reports

Version 1.0.0 of the code-modernization plugin for Claude Code, from the `anthropics/claude-plugins-official` repository, surfaces information in several places. The right one depends on your question.

**Do you need a summary that works without a connection?** Open `REPORT.html`. This one-page report works offline and contains the proof that compares new behavior with old, the rules, the map and a next step ready to copy.

**Do you want to follow progress as it happens?** Use the live progress pane. It runs in the terminal and was in early access at 1.0.0. The estate map, the rule review deck, the sign-off dialog and the proof at a glance all appear there.

**Are you wondering why a rule is listed once when it occurs in several files?** That is proportional rule extraction. The plugin folds repeated findings of the same rule into one, and the number of rules follows the size of the code.

**Do you want to know what usage data the plugin counts?** Read the Telemetry section of its README. According to the changelog, the counts are whole numbers only and can be turned off by a switch. They record which commands run and how far a system gets. They also cover the environment (operating system, python status, path problems on Windows) and the kinds of failure that occur: python missing, blocked by a permission rule, model errors, and errors in the plugin's own scripts. Separately, at session start, the plugin says what it runs on, once per version and machine.